**Worked Example: A First Hire in a New State with `/hiring-review`**

Suppose an employment lawyer runs `/hiring-review`, the offer-letter review skill in the employment-legal plugin of Anthropic's claude-for-legal GitHub repository. The offer contains a non-compete, and the candidate will work remotely from a state where the company has no employees yet.

Claude first checks the jurisdiction table in the plugin's CLAUDE.md configuration file. The state is missing, so the skill has Claude raise this flag: "First hire in [state]. The jurisdiction table doesn't cover this. Research needed before offer goes out." In-depth research on a new jurisdiction is not something the skill takes on alone. It flags that research is needed and relies on the `wage-hour-qa` skill or outside counsel to fill in.

The non-compete comes next. Claude is instructed not to state restrictive-covenant rules from memory, and the same holds for exemption rules when it assesses whether the role is exempt or non-exempt. Each jurisdiction-specific call has to rest on researched, cited sources verified for currency, meaning checked to be still up to date.

The review then closes with the next-steps decision tree defined under `## Outputs` in CLAUDE.md. Its default branches are draft the X, escalate, get more facts, watch and wait, and something else. Because the skill treats those five as a starting point rather than a lock-in, Claude tailors them to this review: "get more facts" could become running `wage-hour-qa` on the new state, and "escalate" could become taking the non-compete question to outside counsel. Claude lays out the options and stops there, since in the skill's words, "The tree is the output; the lawyer picks."